**Q: If we deploy Claude Desktop through our cloud account, I assume every laptop needs cloud credentials or a shared key that we have to rotate?**

No, neither is needed. Anthropic said on June 22, 2026, that with Claude Desktop on AWS, Google Cloud, or Microsoft Foundry there are no shared keys to rotate and no cloud credentials on end-user machines. Employees sign in with the same work account that they use for everything else. The supported routes are IAM Identity Center, Workforce Identity Federation, Microsoft Entra ID, or any OpenID Connect (OIDC) provider, such as Okta.